A platform engineer has an impressive assistant demo and must decide whether to keep maintaining the machinery that runs it or adopt someone else's. etoro, the trading and investing platform, faced that choice. Its first fleet of internal agents ran on an open-source framework, and the team told Anthropic what it learned: "Being early taught us the hard truth: the demo is easy, the loop is everything." So etoro put Claude Code at the center of every agent rather than maintaining that loop itself. CEO Yoni Assia gave the reason: "The engine is Anthropic's full-time job, and it improves every week." According to Anthropic's case study, this left etoro's engineers to build what only they could: how agents route work, delegate to each other, judge their own output, and stay safe.